**How to write a Zoom MCP client that relies on the live server**

Zoom MCP is a hosted server that clients call over the Model Context Protocol (MCP). The zoom-mcp skill in the partner-built Zoom plugin for Claude (anthropics/knowledge-work-plugins on GitHub) gives guidance on discovery, parsing and errors, which can be followed as three steps.

**Step 1: Discover the tools.** Take the catalog from the MCP `tools/list` response. The skill names this response as the current source of truth for what the tools are called, how they are described and what parameter schemas they have. It is also where newly added or removed tools show up. Leave fixed tool counts out of the client's logic.

**Step 2: Check response shapes before parsing.** When writing a parser for results such as those of `search_meetings`, the server's semantic meeting search tool, validate the shape of the response that the server returns live. Field names from older examples should not be relied on.

**Step 3: Handle failures at two layers.** A call can fail at the MCP protocol layer, for which the skill lists the error codes `-32001`, `-32602` and `-32603`. It can also fail underneath, as a Zoom API-style permission or resource failure that is surfaced through the MCP response. Error handling that looks only for the three protocol codes covers just one of the two layers. The skill keeps further detail in its reference file `references/error-codes.md`.